**Decision Guide: Which Zoom App Type Fits the Need**

The partner-built Zoom plugin for Claude, in Anthropic's knowledge-work-plugins repository, has an App Types reference that maps common needs to Zoom Marketplace app types. Its recommendations can be followed as four questions.

**Whose behalf are the API calls made on?**
For calling Zoom APIs for one's own account from a backend, the reference recommends Server-to-Server OAuth, the type built for backend automation. For calling APIs on behalf of users, it recommends a General App, the modular type, with either Admin or User OAuth.

**Will a Zoom product be embedded in the developer's app?**
Embedding calls for a General App together with the SDK embed that matches the product:

- For Zoom meetings, add the Meeting SDK embed.
- For Contact Center, add the Contact Center SDK embed.
- For Phone, add the Phone SDK embed.

**Will the app run inside the Zoom client?**
Apps that run there are called Zoom Apps. A General App can include them, so an in-client app is built as a General App plus Zoom Apps.

**Does the integration receive events?**
If receiving events is the whole job, the Webhook Only type is the match, and the reference advises choosing it only in that case. When the integration has to receive events and also call APIs, the advice is to add webhooks to a General App or to a Server-to-Server OAuth app instead.